An interactive-fiction studio hosts Claude on Microsoft Foundry (hosted on Anthropic). Its stories run so long that they approach the context window limit, and the lead developer wants to know which models can condense earlier chapters without custom code.

The answer is threshold compaction, a beta Messages API feature that summarizes older context when input tokens hit a trigger. On Microsoft Foundry (hosted on Anthropic), and equally on Claude Models on Google Cloud (Google managed), these models support it:

- Claude Fable 5.2, 5.1 and 5
- Claude Mythos 5.2, 5.1 and 5
- Claude Opus 5.6, 5.5, 5, 4.8, 4.7 and 4.6
- Claude Sonnet 5.6, 5.5, 5 and 4.6
- Claude Haiku 5.5

The studio picks one of those seventeen, sends the `compact-2026-01-12` beta header, and puts a `compact_20260112` edit in `context_management.edits`.